Claude Marketplace lets eligible enterprise customers apply a portion of their committed Anthropic spend toward partner solutions listed there. Two conditions apply: the customer must be an eligible enterprise customer, and only part of the commitment can be used this way. Anthropic said on November 4, 2026 that the arrangement gives these customers one commitment across Claude and partner products, covering both new purchases and expansions of a platform already in use.